**For my CLI tool I'm concatenating streamed chunks by hand so I can save Claude's full reply afterwards. Is there something built into the TypeScript library for that?**

There is, and it removes the manual concatenation. The streaming helper of the Anthropic TypeScript SDK, `anthropic.messages.stream()`, accumulates the message for you. Chain `.on("text", ...)` onto it to print each piece of text on arrival, then await `stream.finalMessage()` to receive the whole message object for saving.

```typescript
const anthropic = new Anthropic();
const messages: Anthropic.MessageCreateParams["messages"] = [
  { role: "user", content: "Write a haiku about terminals" }
];

const stream = anthropic.messages
  .stream({ model: "claude-opus-5-6", max_tokens: 1024, messages })
  .on("text", (text) => {
    console.log(text);
  });

const message = await stream.finalMessage();
console.log(message);
```

The alternative call, `messages.create()` with `stream: true`, doesn't build that final message.